**Decision Guide: Does the MongoDB Atlas Plugin for Claude Fit the Task?**

The MongoDB Atlas plugin appears in the Claude marketplace with an "Add to Claude" link. The questions below match common needs against what its listing says it does.

**Is the goal to administer Atlas, to work with data, or both?**
Either goal fits. The plugin lets a user manage MongoDB Atlas resources and also read and write cluster data, directly through Claude.

**What can it connect to?**
The listing says "any MongoDB cluster or Atlas project." After connecting, the user can inspect schemas and indexes, run queries and aggregations, and read or write documents.

**How are requests made?**
They are made in natural language. A user could ask Claude, for example, to show the indexes on a collection or to run an aggregation over it.

**Is the concern slow performance?**
The plugin reaches the Atlas Performance Advisor and brings back slow query analysis, index suggestions and schema recommendations. Its tool list contains `atlas-get-performance-advisor` for this area.

**Does the work involve streaming data?**
Building streaming pipelines is one of the listed key features. It applies to Atlas Stream Processing, and it covers three kinds of object: workspaces, connections and processors. The user can create them, monitor them and manage them. Four tools carry the streams name: `atlas-streams-discover`, `atlas-streams-build`, `atlas-streams-manage` and `atlas-streams-teardown`.